**Design Note: Where a Claude Chat App Keeps Its API Key**

*Context.* We are building a web and mobile chat app that answers questions with `claude-haiku-4-5` through the Anthropic API. The first proposal had the browser and the mobile client call the API themselves.

*Decision.* The proposal is rejected. Requests to the Anthropic API should never be made directly from client-side code.

*Reasoning.* Every request to the Anthropic API must carry four essential fields:

- an API key, which identifies the request to Anthropic
- the name of the model to use
- a messages list holding the user's input text
- max tokens, the limit on how many tokens (small chunks of text) Claude can generate

The API key is a secret used for authentication. A client that calls the API directly has to contain that key, and exposing it in client code is a serious security vulnerability, because anyone could extract it and make unauthorized requests.

*Chosen architecture.* The web and mobile apps send requests only to our own server. The server stores the key securely and uses it to call the Anthropic API. When the response arrives, the server forwards the generated text to the client, which displays it in the user interface.

*Implementation options.* The server can reach the API through an official SDK or with plain HTTP requests. Anthropic provides SDKs for Python, TypeScript, JavaScript, Go, and Ruby. The existence of JavaScript and TypeScript SDKs does not change the rule above: if we choose one of them, it runs on our server and not in the client app.